**Review exercises: organization webhooks and user profile enforcement (Claude API beta)**

Background: an enforcement action is a restriction or ban on a user profile, and organization webhooks deliver organization events to a registered endpoint.

**1. You put both user profile event types in an endpoint's `enabled_events`. No traffic arrives. Is the endpoint misconfigured?**
Silence is expected. `enabled_events`, set on create or update, selects the types an endpoint receives, but delivery of `user_profile.enforcement_action_opened` and `user_profile.enforcement_action_resolved` isn't live. Registration and handler development are what's available.

**2. By the event definitions, which endings trigger the resolved event: (a) Anthropic resolves the action, (b) `expires_at` passes, (c) the profile is deleted?**
Cases (a) and (b). Deletion ends open actions too, with no `user_profile.enforcement_action_resolved` event.

**3. A handler receives a resolved event and retrieves the profile immediately. Should it wait and retry in case the profile hasn't caught up?**
That isn't needed. An event goes out only after the profile shows the change, so the resolved action is already missing from `enforcement_actions`. The profile may show a later change as well.

**4. Listing profiles with `enforcement_status[]=restricted` and `enforcement_status[]=banned` returns an empty page whose `next_page` isn't `null`. Are you finished?**
You aren't. Short and empty pages can occur before the end, and only a `null` `next_page` closes the list.

**5. A service account key, scoped to the organization, belongs to an account with the `developer` role. Can it replace an endpoint's signing secret?**
It can't. `developer` permits listing and getting endpoints. Replacing a secret requires `admin`, as do create, update, and delete.